**What remains on the host when a session's container is gone**

Deliverables, intermediate files, and the downloaded `skills/` tree are what you find on the host after a self-hosted Claude Managed Agents (beta) sandbox exits, provided the spawn script mounted a host directory into it. Expect more than final results in that folder. The location is your choice. The example script creates one folder per session with `mkdir -p "/host/outputs/$ANTHROPIC_SESSION_ID"` and attaches it to the sandbox's `/workspace` path through this `docker run` flag:

```bash
-v "/host/outputs/$ANTHROPIC_SESSION_ID":/workspace
```